**My mental model of Claude API prompt caching is "upload the history once, then send only what's new." Correct?**

That model is wrong about the mechanism. With prompt caching enabled, each turn still sends the full conversation, including the system prompt, tool definitions and all prior turns. Caching changes the billing. Whatever part of the request is already cached gets charged at the model's cache-read rate instead of the base input rate, and the cache-read rate is a small fraction of base input that varies by model.

Think of it as a discount on repeated content rather than a removal of it. Content that is unique to a single request can never be cached, so a workload made mostly of such payload saves little.